`client.Beta.Environments.Delete` removes a Claude Managed Agents environment in the Anthropic Go SDK. It has one precondition: deletion is possible only if no sessions reference the environment. A session references an environment through the `EnvironmentID` that it was created with. The call takes the context, the environment ID and an `anthropic.BetaEnvironmentDeleteParams` value.

```go
_, err = client.Beta.Environments.Delete(ctx, environment.ID, anthropic.BetaEnvironmentDeleteParams{})
if err != nil {
    panic(err)
}
```